**Q: If our RDS database fails over and is briefly unreachable, can Claude apps gateway tasks stay healthy behind the load balancer?**

Yes, set `store.readiness_grace_seconds` in the gateway config. It keeps tasks passing the `GET /readyz` health check through a short database outage such as an Amazon RDS failover. In the worked AWS example (customer-managed infrastructure, not a supported production deployment), the load balancer's target group checks `/readyz`, and the store is the Amazon RDS for PostgreSQL database that holds session state. The sample `gateway.yaml` has the key commented out with a value of 300. Enabled, it reads:

```yaml
store:
  postgres_url: ${GATEWAY_POSTGRES_URL}
  readiness_grace_seconds: 300
```

On ECS, `gateway.yaml` is copied into the container image at build time.